**Which parts of administration can a Claude Enterprise custom role delegate, and where's the list?**

There are seven admin areas:

- Identity & Access
- Billing
- Analytics
- Privacy
- User Management
- Libraries
- Directory

To find them, go to Organization settings > Roles, then either open an existing role or click "Add role" to start a new one. Select the Permissions tab, which sits between the Capabilities tab and the Connectors tab. Every area is listed there with its own access level, so one role might cover Billing while another covers Analytics.